**Aiming readiness and log commands at the same tunnel pods**

Verifying a Helm-based MCP tunnel in Claude Enterprise means asking two questions of one set of pods: whether they are ready, and whether their tunnel clients connected to Anthropic. Substitute your own install name for `mcp-tunnel` if it differs, then run the readiness command:

```bash
kubectl -n mcp-tunnel get pods -l app.kubernetes.io/component=gateway
```

The connection command follows:

```bash
kubectl -n mcp-tunnel logs -l app.kubernetes.io/component=gateway -c tunnel-client --prefix --tail=-1 |
  grep -E "relay authenticated|at capacity"
```

Both reach those pods through the label selector `app.kubernetes.io/component=gateway`.